**Q: OAuth redirect error when authorizing my Zoom Team Chat app. I'm guessing my callback URL isn't allow-listed?**

That guess matches the cause given in the Zoom plugin's Team Chat environment setup guide, found in the anthropics/knowledge-work-plugins repository. It attributes an OAuth redirect error to the redirect URL not being in the allow list. The fix is to add the full redirect URL to the OAuth allow lists, which hold the URLs Zoom accepts as valid OAuth redirects. You set them on the app's **Basic Info** page, alongside the redirect URL itself. If your production callback is `https://yourdomain.com/auth/callback`, for example, add that complete URL.